`npm run dev` in the assistant-ui × Claude Managed Agents quickstart passes `--hostname localhost`, so the development server binds to localhost only. The demo has no auth. Its setup guide says not to tunnel it to the public internet without first adding real authentication and per-user session scoping. The suggested way to scope is to put a user id in session `metadata` and check it in `ownedSession()`, the gate in `lib/owned-session.ts` that every session-touching route goes through.